Capitec, the South African bank, has adopted Claude across its whole business, with different groups reaching it by different routes. HR, marketing and the rest of head office use Claude Enterprise. Developers work in Claude Code, which they access through Claude Enterprise. The bank's own servers connect to Claude through Amazon Bedrock, and that route covers the agents that act when a client calls.